**Our project is pinned to a particular Next.js release. Can Context7 give Claude Code the docs for that exact version?**

It can, provided the version is among those available. With the Context7 plugin, maintained by Upstash, you request version-specific documentation by including the version in the library ID, the identifier Context7 uses for a library. The ID for Next.js is `/vercel/next.js`, and a versioned form looks like this:

```
/vercel/next.js/v15.1.8
```

To see your options, use the plugin's `resolve-library-id` tool. It returns the available versions along with the identifier, so you can pick the one that matches your project.